`strict: true` is a setting on a tool definition in the Claude API. It enables strict tool use, which holds the inputs Claude produces for that tool to the tool's schema.

```json
{
  "name": "get_weather",
  "description": "Get current weather for a location",
  "strict": true,
  "input_schema": {
    "type": "object",
    "properties": {
      "location": {"type": "string"}
    },
    "required": ["location"],
    "additionalProperties": false
  }
}
```

Claude Opus 5.6 and Claude Sonnet 5.6 accept up to 256 strict tools in a single request. In a CMEK organization, leave `strict` out for Claude Fable and Claude Mythos models, because strict tool use is not available for them there.